**Q: A classmate said the bar exam isn't the same format everywhere right now, and that NextGen only started in some places. Is that how the claude-for-legal bar prep skill sees it?**

Your classmate's account matches it. The `bar-prep-questions` skill in the law-student plugin of Anthropic's claude-for-legal repository describes the US bar exam as "in transition". According to the skill, as of the July 2026 administration the NextGen Bar Exam, developed by the NCBE, had launched in some jurisdictions. Others continued to administer the traditional Uniform Bar Exam, which consists of the MBE, MEE and MPT. The skill treats state-specific exams, such as those of California, Louisiana and Puerto Rico, as a separate category.